# Code review: handling tool outputs in a TypeScript Agent SDK app

This pull request for a Claude Agent SDK (TypeScript) application added two helpers, one for MCP tool results and one for the `ShowOnboardingRolePicker` tool.

```typescript
function blocks(out: McpOutput) {
  return out as { type: string }[];
}

function role(out: ShowOnboardingRolePickerOutput) {
  return out.role ?? "dismissed";
}
```

**Comment 1, on `blocks`.** MCP tools are named dynamically as `mcp__<server>__<tool>`, and the server decides the result's form: either a string or an array of content blocks. The cast breaks on strings. The value can also be `undefined` at runtime, even though the exported `McpOutput` type omits that case. The type's trailing plain-object branch needs no handler of its own, since it is an artifact of schema generation.

**Comment 2, also on `blocks`.** When a result carries `structuredContent` or resource links as well, look in `tool_use_result`. The `McpOutput` value is held there in the `content` member.

**Comment 3, on `role`.** A missing `role` does not prove that the user closed the picker. The tool has three outcomes: `role` is set when the user chose a role chip or typed a role, `dismissed: true` appears when they closed the picker, and an empty object means that they approved the call without selecting a role.

The revised version:

```typescript
function blocks(out: McpOutput | undefined) {
  if (out === undefined) return [];
  if (typeof out === "string") return [out];
  return Array.isArray(out) ? out : [];
}

function role(out: ShowOnboardingRolePickerOutput) {
  if (out.role !== undefined) return out.role;
  return out.dismissed ? "dismissed" : "approved without a role";
}
```